Two department heads at an insurance broker share one AI budget. The help desk lead is buried in incoming tickets, and the finance lead's analysts still assess risk by hand. Each wants to know what Anthropic says its models on Google's cloud do for their kind of work.

Anthropic's Claude on Google Cloud page describes a use case for each. For customer support, it lists ticket triage, complex inquiries, and multi-step support workflows, handled with the context and conversational tone that customers expect. For financial analysis, Anthropic describes taking teams from entry-level analysis to advanced predictive modeling, and moving beyond manual processes to intelligent risk management. The help desk lead's backlog corresponds to ticket triage, and the finance lead's hand-run assessments correspond to the manual processes that Anthropic says teams can move beyond.